**Q: I've built event-driven systems before. With the Claude Agent SDK, the task title and its ID arrive in different messages. What's the clean way to join them?**

Use a pending map. Store each `TaskCreate` input under the `tool_use` block's `id`. When a `tool_result` block arrives, look up the entry by `tool_use_id` and remove it. If the result has `is_error` or no `task.id`, add nothing. Otherwise, add the task under `task.id` with status `pending`. In TypeScript:

```typescript
const tasks = new Map<string, { subject: string; activeForm?: string; status: string }>();
const pendingCreates = new Map<string, { subject: string; activeForm?: string }>();

function handleToolResult(block: { tool_use_id: string; is_error?: boolean }, result: unknown) {
  const create = pendingCreates.get(block.tool_use_id);
  if (!create) return;
  pendingCreates.delete(block.tool_use_id);
  if (block.is_error) return;
  const out = result as { task?: { id: string } };
  if (!out?.task?.id) return;
  tasks.set(out.task.id, { ...create, status: "pending" });
}
```

Pass the user message's `tool_use_result` field as `result`.